On the Claude API, the code execution environment where Agent Skills run has no network access and cannot install packages at runtime, whereas claude.ai can install from npm and PyPI. A Skill instruction that simply tells Claude to "Use the pdf library to process the file" treats the library as already present. The author should instead name every package the Skill needs in `SKILL.md`, its main file, and confirm that each is available. The authoring rule behind this is "avoid assuming tools are installed."